A board game publisher offers a rules helper powered by the Claude API. Its new card game resembles several classics but scores differently, and players report that the helper sometimes explains scoring as those older games do it, even though the rulebook is in the prompt.

External knowledge restriction is the technique for this case. The developer explicitly instructs Claude to use only information from the provided documents and not its general knowledge. Anthropic lists it as an advanced way to reduce hallucinations, which include text that is inconsistent with the given context.

```text
<documents>
{{RULEBOOK}}
</documents>

Answer the player's question using only information from these documents. Do not use your general knowledge. If the documents lack the necessary information, say "I don't know."
```

The last line adds a second technique, permission to admit uncertainty, so Claude has an acceptable reply when the rulebook is silent.